**Java dev, already on `com.anthropic:anthropic-java`. What's the minimum change to point it at Claude Models on Google Cloud (Anthropic managed)?**

Add one dependency and give the client builder a backend. The extra artifact is `com.anthropic:anthropic-java-google-cloud`, and it sits alongside `com.anthropic:anthropic-java`. Both must be at the same version, the latest one, so bump your existing dependency if it's behind.

The class to pass is `GoogleCloudBackend`, from the `com.anthropic.googlecloud.backends` package:

```java
import com.anthropic.googlecloud.backends.GoogleCloudBackend;

var client = AnthropicOkHttpClient.builder()
    .backend(GoogleCloudBackend.fromEnv())
    .build();
```

You still build with `AnthropicOkHttpClient.builder()`, and the backend is the piece that targets Claude Models on Google Cloud (Anthropic managed). This Java client is in beta.